Anthropic's own collector receives only allowlist-filtered spans from Claude for M365, with sensitive attributes always stripped. After the add-in has loaded the settings of a custom OpenTelemetry collector, it sends spans solely to that custom collector. For a collector set in the Claude admin console, two windows are exceptions: the time before its settings have loaded, and the time after a read of them fails until a later read succeeds. Traces and diagnostic logs sent during those windows take Anthropic's filtered path.